**Q: Fast mode was on before we applied the HIPAA configuration, and it's still on. That means it's cleared for PHI, right?**

No. Fast mode in Claude Code, which is in research preview, is not covered under your Business Associate Agreement (BAA), so protected health information (PHI) must be kept out of it.

It stayed on because applying the HIPAA configuration doesn't change this setting. The configuration is the Claude Enterprise organization setting that brings Claude Code and Cowork sessions on a member's own computer (local mode) under the BAA, but a feature can be usable in those sessions and still fall outside coverage. Fast mode is off until an Owner turns it on in **Organization settings > Claude Code**, so that page is where an Owner should check its state.